# Questions and answers: members' personal Plugins in the Claude API

**Can the Organization endpoints see a member's personal plugin marketplace?**
Yes. In the Claude API's beta Organization endpoints, List Plugin Marketplaces (`GET /v1/organizations/plugin_marketplaces`) returns the marketplaces that Plugins live in. The result includes members' personal marketplaces next to the organization's own, ordered newest first.

**How do I learn who a member has shared a Plugin with?**
Call List Plugin Shares:

```
GET /v1/organizations/plugins/{plugin_id}/shares
```

It lists the shares that the owner of a member-owned Plugin has given.

**Who can receive a share?**
There are three possibilities. The owner may share with every member of the organization, with an RBAC Group (a group of Users in the Claude Enterprise tenant), or with one member.

**In what order do shares appear?**
The most recently granted share comes first.

**How can I get the files of a Plugin version?**
Download Plugin Version Archive returns one version's `.zip` archive:

```
GET /v1/organizations/plugins/{plugin_id}/versions/{version}/content
```

The archive is delivered exactly as stored.

**Does downloading a member's Plugin leave a record?**
It can. According to Anthropic's documentation, downloads of Plugins from members' personal plugin marketplaces can be recorded on the Compliance API activity feed. The statement is about Plugins from personal marketplaces specifically, and it says that such downloads can be recorded, not that every one is.